**Checking for truncated advice without reading it**

An application that caps advisor output may want to know when guidance was cut short, even from an encrypting advisor such as Claude Opus 5.6. The Claude API's beta advisor tool allows that, because `advisor_redacted_result` (encrypted) and `advisor_result` (plaintext) each include `stop_reason`. A failed consultation must be filtered out first, since `advisor_tool_result_error` holds `error_code` instead. In this Python code, `block` is an `advisor_tool_result` block:

```python
if block.content.type == "advisor_tool_result_error":
    print(block.content.error_code)
elif block.content.stop_reason == "max_tokens":
    print("advice hit the tool's max_tokens cap")
```